**Cleaning up key files once tunnel setup has passed**

The last step of bringing your own certificate authority (CA) to a Claude Enterprise MCP tunnel on Docker Compose is dealing with the loose copy of its key. If you just generated the CA, the key goes from its creation directory into a secrets manager. If the CA came from an earlier install, your working copy gets deleted. Don't extend the cleanup to the deployment directory: setup reads the `ca.key` in `data/own-ca`, so that file has to remain.